**Order of operations when rolling out a new Claude Desktop key**

Update first, then add the key. That sequence protects a Claude Desktop fleet in which some devices still run an older version, because those versions don't react uniformly to a setting they have never heard of. Windows, Linux and macOS each behave in their own way, and on the first two the result can include losing the connection. Before adding a key to a profile, policy or managed file, confirm that the device's Claude Desktop version recognizes it.